An IT lead at a property management firm oversees three pieces of phone tooling: a dialer shown inside a web page, a backend service that receives call data, and clickable links that start a call. She wants one quick check for each. The Zoom Phone preflight runbook in the partner-built Zoom plugin calls these integration surfaces and lists what to confirm for each one.

For Smart Embed, the embedded surface, the iframe or script must be loaded and an approved domain must be configured. For API/Webhook, the access token must be valid and the webhook endpoint must be reachable. For URI launch, the endpoint must use a supported scheme and the client must be signed in.

Because the conditions differ by surface, she first decides which surface a complaint belongs to and then confirms its two conditions before any deep debugging.